A catering app uploads each day's menu PDF so that Claude can answer customer questions about it. Tomorrow brings a new menu, so the developer wants today's upload to lapse after a day and wants to record when that happens.

The Files API on Claude Platform supports temporary files. In the TypeScript SDK (0.119.0 or later, no beta header), `expires_in_seconds` goes next to `file` in the upload call, and the returned object gives the expiry time in `expires_at`.

```typescript
import Anthropic, { toFile } from "@anthropic-ai/sdk";
import fs from "fs";

const client = new Anthropic();

const temporary = await client.files.upload({
  file: await toFile(fs.createReadStream("menu.pdf"), undefined, {
    type: "application/pdf",
  }),
  expires_in_seconds: 86400,
});
console.log(`Expires at: ${temporary.expires_at}`);
```

The value 86400 is one day, counted from the upload. It sits within the allowed range of 3,600 to 7,776,000 seconds.